Priya's company sells a floor-plan editor that runs in the browser. She already has a working MCP App in Claude, served by a remote MCP server, but its interface shows only a text summary of each plan. Customers want to work in the real editor, and she doesn't want to rebuild it.

An embedded site fits her goal. It is a website that an MCP App loads in an `<iframe>` inside its view, and a view is one rendered instance of the app's UI in Claude. A product's own editor or dashboard is a typical thing to show this way.

The feature is for developers in Priya's position, with a working MCP App on a remote MCP server. She declares the editor's origin, and Claude has to allow that origin for her connector before the editor loads.